**Moving Claude Code hook logic to a server**

A team may want its hook logic to live in a web server, a cloud function or an external service such as a shared audit service, and not in a shell command. Claude Code supports this by sending each event as a POST request. The payload is identical to the JSON a command hook gets on stdin, and the service answers through its response body in the JSON format command hooks use for output. The setting that selects this delivery is `type: "http"`, known as an HTTP hook.